How much a `tool_addition` or `tool_removal` block affects depends on the reference in its `tool` field, assuming the block isn't defining a tool in the message. This applies to the Claude Messages API beta for mid-conversation tool changes. All tools of an MCP toolset are targeted by `server_name` with `mcp_toolset_reference`. A single MCP connector tool needs both `server_name` and `name`, under `mcp_tool_reference`. An ordinary tool declared in the `tools` array is identified as `{"type": "tool_reference", "name": "..."}`.